**A fictional incident thread used as test data**

For test material, Anthropic's oncall-kit repository on GitHub, which helps teams use Claude to investigate on-call alerts, includes an invented incident conversation that describes no real outage. It follows one incident from start to finish. A bot announces a firing alert, and the responding engineer rules out an initial hypothesis, consults a metrics panel, searches logs and reviews recent deploys. Once the root cause is named and a fix is given, the metrics return to baseline and the engineer marks the incident resolved. This fictional test fixture is INC-2013, stored at `test-fixtures/corpus/threads/INC-2013.md`.